An event is the unit of communication in Claude Managed Agents (beta). User turns, tool results and status updates are all events, exchanged between the developer's application and the agent. Once a session (a running agent instance) has started, the application submits user messages as events. Claude then runs tools autonomously, and the results stream back through server-sent events, known as SSE.